**Worked example: checking a local Claude Code marketplace**

A maintainer keeps a Claude Code plugin marketplace in a folder called `your-marketplace`, with the catalog saved as `your-marketplace/.claude-plugin/marketplace.json`. The folder `your-marketplace` is the marketplace root.

**Validating.** `claude plugin validate <path>` accepts the root or the marketplace file, so either command works:

```bash
claude plugin validate your-marketplace
claude plugin validate your-marketplace/.claude-plugin/marketplace.json
```

The filename matters. A copy saved under another name would not be validated as a marketplace, because only a file named `marketplace.json` is checked as a marketplace rather than as a plugin manifest.

**Reading the output.** Suppose three kinds of message come back.

- One mentions `plugins.1.source`. Messages identify a plugin entry by its index, and the same location can also be written `plugins[1].source`.
- One begins with `plugins[2] plugin.json →`. That prefix means the problem is in that plugin's own files.
- One is a warning that mentions Claude Desktop. Such warnings flag names that Claude Desktop rejects.

**Registering it.** The same two paths match the two local marketplace source types, the objects that tell Claude Code where to find a marketplace file. A `directory` source sets `path` to the root, the directory containing `.claude-plugin/marketplace.json`. A `file` source sets `path` to the marketplace file, which Claude Code reads in place, counting two levels up to find the root. With the file at `<root>/.claude-plugin/marketplace.json`, as here, both types arrive at `your-marketplace`.